**Adaptive thinking on Claude Haiku 4.5: possible?**

It isn't. Claude Haiku 4.5 has only extended thinking, the mode where `thinking.type` is `"enabled"` and `budget_tokens` sets the depth. Claude Opus 4.5 is in the same position. Claude API requests to either model should keep their budget, as in this Python argument:

```python
thinking={"type": "enabled", "budget_tokens": 10000},
```

The time to drop `budget_tokens` is when the workload moves to a model that offers adaptive thinking, such as Claude Sonnet 4.6 or Claude Opus 4.6. If you also run Claude Opus 4.5, that model is itself deprecated. Anthropic's Model deprecations page gives its retirement date and replacement, which helps in planning when those calls will change.